**Worked example: a slow test run and a quick lookup in one Claude response**

A Python program calls the Claude Messages API directly, on a model that supports async tools, which are tools whose work continues in the background. It has its own loop because the SDK's tool runner has no support for async tools. The program offers `run_tests`, which takes minutes, and `list_packages`, which returns at once. It also declares the wait tool:

```python
{"type": "wait_20261101", "name": "wait", "max_wait_seconds": 600}
```

The user asks for a test run of the `api` package and a list of the repository's packages.

**Step 1: two calls arrive together.** Suppose the response holds two `tool_use` blocks, one for `run_tests` and one for `list_packages`. This is parallel tool use, in which Claude calls several tools in one response. Only one of these two calls is async, so the loop has to treat them differently.

**Step 2: the quick call.** The program reads the `tool_use` block for `list_packages`, runs the tool, and formats the output as a `tool_result` block. Every call that finishes right away follows this pattern.

**Step 3: the slow call.** The program starts `run_tests` in the background and answers it with a running result. The final output goes to Claude later, as a late result.

**Step 4: an early stop.** Suppose the next response has the stop reason `max_tokens` while the tests are still running. This stop reason ends the loop early, as `refusal` does, so the program must be ready for both. Its cleanup code stops the test run and adds to `messages` a `tool_result` with `"status": "failed"` for the `run_tests` call. The cleanup sends no request. After a `max_tokens` stop, the developer raises `max_tokens` in the loop and runs the program again.